Handed his first review of an AI tool, a junior product counsel has no earlier example to copy and wants to know what the finished document will cover.

When no house format was captured, the aia-generation skill in the ai-governance-legal plugin (repository anthropics/claude-for-legal) uses a default AI impact assessment template. It opens with an executive summary and continues through nine numbered sections:

1. System description
2. Affected parties
3. Data inputs
4. Decision-making and oversight
5. Accuracy and bias
6. Regulatory classification
7. AI policy consistency
8. Risks and mitigations
9. Recommendation

After the recommendation comes a "Cite check" notice, which warns that the regulatory citations were generated by an AI model and have not been verified against primary sources. The order follows the questions an assessment answers, from what the system does to whether it is okay to deploy.